**The halt text in Claude's computer use toolset**

The halt text is the fixed reply for calls that were skipped in a batch action, meaning several `tool_use` blocks that Claude sends in one turn with `computer_toolset_20260801`. The agent loop must go through every block instead of reading just the first, execute them in sequence, and stop at the first failure. Each block left over is answered with:

```
Not executed: an earlier computer action in this turn failed.
```

A loop that is not yet able to run batches can use the tool parameters to limit Claude to one action per turn.